Creating, fetching and listing user profiles each has its own method in the Anthropic C# SDK for the Claude API. A new profile comes from `client.UserProfiles.Create(...)`, a single one is fetched with `.Retrieve(id)`, and `.List()` lists them. No beta client path is involved, since the feature is non-beta. Once the code holds the returned profile id, it passes that id along with the message by setting `UserProfileID` on `MessageCreateParams`.